A site reliability engineer maintains a status page listing how much traffic each team may send to the Claude API. She keeps a hand-made lookup table that turns category codes into readable labels, and it goes stale.

Rate limits in the Anthropic TypeScript SDK gained a readable name in version 0.127.0 (2026-09-18). That release added `group`, which contains `display_name`, and deprecated `group_type`. Her page can show the `display_name` from `group`, and code that depends on the deprecated `group_type` should move over.

For workspace rate limits specifically, version 0.129.0 (2026-09-28) added `include_inherited` and `source`. These two additions were made to workspace rate limits, whereas the `group` change was made to rate limits generally. Version 0.129.0 or later includes all of them.